What should the replacement be called, and under which key does the value go? A board game publisher's engineer is asking while holding a new credential for the cluster that lets Claude query inventory.

Her Claude Enterprise MCP tunnel is a Helm install, and she stores the connect token (the cluster's credential for connecting) herself. After a leak, the new token goes into a new Secret named `tunnel-connect-` plus a timestamp, under the key `connect-token`:

```bash
(
  printf 'Connect token: '; read -rs TOKEN; echo
  [ -n "$TOKEN" ] && printf %s "$TOKEN" |
    kubectl -n mcp-tunnel create secret generic "tunnel-connect-$(date +%Y%m%d%H%M)" \
      --from-file=connect-token=/dev/stdin
)
```

`kubectl` prints the new Secret's name, which becomes the value of `tunnel.connectTokenSecret` in `values.yaml`. An install with another install name uses that name in place of `mcp-tunnel`.